Registering a CA and retrieving a tunnel token are part of initializing an MCP tunnel on Claude Platform (research preview), and `setup init` must be told where the Claude API lives. There are two ways to hand over that base URL. One is an environment variable named `API_URL` that the command reads; the other is the `--api-url` flag. The setting is required, so one of the two has to carry a value when `setup init` runs.